**`inference_data_privacy` and `external_storage_id`**

The `external_storage_id` fields under `inference_data_privacy` link a Claude API workspace to a customer-owned storage bucket. Use them to see which workspaces a bucket failure affects. List your workspaces through the Admin API with `include_default=true` and the `anthropic-beta: efs-2026-10-01` header, then look for the failed bucket's ID in those fields. That ID starts with `estrg_` and arrives as `data.id` in an `external_storage.failed` organization webhook event (beta).